**Q: I'm new to this. I set up Claude Desktop on 3P for Google Cloud's Agent Platform and haven't configured any authentication keys yet. Whose credentials would it use?**

It would use whatever Application Default Credentials exist on the device. The Google client library falls back to its standard search path, in this order:

1. `~/.config/gcloud/application_default_credentials.json`
2. The environment's metadata server

This fallback happens only when none of these is set: `inferenceVertexCredentialsFile` (a service-account JSON file), the OAuth client keys for in-app Google sign-in, the Workforce Identity keys for signing in with your own identity provider, or `inferenceCredentialHelper` (an executable that prints a bearer token).